**Self-test: five true-or-false statements about Claude Managed Agents**

In these statements, an agent is the stored configuration at `/v1/agents`, and a session is one stateful interaction with it.

**1. MCP server connections are declared in the agent's `tools` array.**
False. Connections have their own optional array, `mcp_servers`. The optional `tools` array is for the agent toolset, the MCP toolset and custom tools.

**2. A single field configures subagents, dynamic workflows and the advisor.**
True. That field is the optional `multiagent` object on the agent.

**3. A cron job may call `agents.create()` on each tick, provided that the configuration never changes.**
False. An unchanged configuration still leaves orphaned agent objects behind, adds create latency to every invocation and defeats the versioning model. Hoist the call into one-time setup and persist the agent ID.

**4. `ant apply` has to run from CI.**
False. The recommended practice is to define agents and environments (container provisioning templates) as version-controlled files and sync them with this `ant` CLI command, either by hand or from CI.

**5. The following Python code sets an advisory token allowance that the model uses to pace itself.**

```python
session = client.beta.sessions.create(
    agent=AGENT_ID,
    environment_id=ENVIRONMENT_ID,
    budget={
        "type": "limit",
        "max_list_cost": {"amount": "1200", "currency": "USD"},
    },
)
```

False. An advisory, token-denominated allowance for one agentic loop describes `task_budget` on the Messages API. This code sets a session budget, a hard dollar cap that the platform enforces on one session. The amount is in cents, so `"1200"` is $12.00 at public list rates. The check runs before each model request, and the request that crosses the cap completes, so the final cost can land above it. The session then goes `idle` with `stop_reason: budget_reached`.